**Q: With monday.com's Claude Coding integration, where does the work execute, and how do results get back to the team?**

Claude Managed Agents executes in the customer's own environment. According to an August 2026 claude.com article, teams first connect Claude in the monday dashboard, then plan tasks and assign them to agents. Results and updates land back on the ticket. After that, the task hands off either to the next agent or to a human for review. The article sums up the path as running from business need to working code and back to the business user.